App roles matter to the `azure` credential supplier when a model gateway's Microsoft Entra ID app registration requires one. The role goes to the Azure identity of the self-hosted Claude Managed Agents server, because the token is issued to that identity. Make the assignment before you start the server. One made later has no effect until the server gets another token.